**Legacy Zero Data Retention (ZDR) and two Admin API paths to EFS**

Legacy Zero Data Retention (ZDR) gives way to Enterprise Frontier Safeguards (EFS, beta) for a workspace in two Admin API situations. An existing Legacy ZDR workspace moves to EFS when you attach your customer-owned Google Cloud Storage bucket. A workspace created with the bucket already attached uses EFS from the start, even when the organization has Legacy ZDR. The second path is also the fallback: use it if the attach fails and the error's `message` says the workspace can't move to your own storage.